**Where regulated financial institutions compare notes on MCP**

People from regulated financial institutions who are adopting the Model Context Protocol (MCP) have a community group for pinning down common adoption and interoperability problems, trading lessons from their implementations, and matching their needs to existing protocol capabilities and ongoing community efforts. That group is the Financial Services Interest Group (FSIG), whose chartered group type is Interest Group.